Nuanced, context-aware conversations carried over secure enterprise channels open "entirely new possibilities for how companies and customers interact," according to one data science leader. On that basis he holds that Claude changes, at a fundamental level, what automated customer care can do. The leader is Michael Griffiths, Senior Director of Data Science, quoted by Anthropic on its customer support solutions page.